Three questions frame a first measurement of Claude Code's effect on engineering. Does work ship faster? Look at code review turnaround and the cycle time of a pull request (PR) from open to merge. Does each change take less work? Count review iterations, review comments and rework per PR. What did the freed capacity produce? Track deployment frequency, PRs per engineer and the named backlog items that teams shipped. These time, effort and volume groups make up Anthropic's starting set of impact metrics, offered as directional reference points and explicitly not as rules.